An engineer at a construction firm needs Claude to fetch project records. A job number is always needed, and staff sometimes want just a few details from a fixed list. She wants a pattern to copy.

A tool definition for the Claude Messages API, sent in the request's `tools` list, handles this. The example below comes from Meridian, a fictional consultancy in a Claude Academy lesson; its description is cut short.

```json
{
  "name": "lookup_project_status",
  "description": "Returns current facts about a single Meridian …",
  "input_schema": {
    "type": "object",
    "properties": {
      "project_id": {
        "type": "string",
        "description": "Full Meridian job number in the format MEG-YYYY-NNNN, e.g. MEG-2026-0142."
      },
      "fields": {
        "type": "array",
        "items": {
          "type": "string",
          "enum": ["phase", "status", "lead", "hours", "deadline", "site", "client"]
        },
        "description": "Which fields to return. Omit to return everything."
      }
    },
    "required": ["project_id"]
  },
  "input_examples": [
    {"project_id": "MEG-2026-0142", "fields": ["phase", "status"]},
    {"project_id": "MEG-2024-0233"}
  ]
}
```

`project_id` is a required string. `fields` is an optional array whose `enum` lists the allowed values. The examples show one call with `fields` and one without.